**Controls for `data/` on a tunnel host**

`data/`, inside the deployment directory of a Claude Enterprise MCP tunnel on Docker Compose, contains the TLS key and the connect token. It also contains the certificate authority (CA) key, except when you use your own server certificate. Four practices protect it:

- Apply your file-permission controls.
- Apply your encryption-at-rest controls.
- Regard access to Docker as root access.
- Keep an encrypted backup, and refresh it whenever there is a new CA or a new token.